**Q: What makes a lead urgent enough that the speed-to-lead skill in Anthropic's Small Business plugin wants a person to see it right away?**

That is the Hot bucket, whose action is "route to a human now." The skill defines a Hot inquiry as one that fits the owner's profile and shows urgency, and it lists five default signals:

- Explicit timing, such as "this week," "urgent," or "our system is down"
- A named budget or an approved project
- A question about availability or start dates
- A repeat customer or a named referral
- A deal size well above the owner's average

Owners can add their own signals in the stored qualification criteria, under the heading "Hot signals, beyond the defaults."